# Which status did the transcript request return, and what now?

Use this guide in the error handler of a client for the Compliance API's local session messages endpoint, `GET /v1/compliance/apps/sessions/local/{session_id}/messages`. Local sessions are conversations that Claude Enterprise users run on their own machines in products such as Claude Code, Cowork and Claude Science.

**404 Not Found** has four possible causes, so it does not prove the ID is wrong:

- every call in the session has aged past the retention period;
- the session belongs to an organization your key cannot read;
- the session does not exist;
- zero data retention is in effect for it.

Partial aging is not an error. If only the earliest calls have expired, the transcript opens with one `content_unavailable` placeholder whose `reason` is `retention_elapsed`, and the retained messages come after it.

**400 Bad Request** needs a look at the message. A malformed session ID causes one. On a very large session, a page that is too large to read causes another, and that request must not be retried. If it used `order=desc`, switch to an oldest-first read from page one: omit `order`, omit `page`, and allow at least 5 minutes in the client's request timeout.

**429 with `error.details.error_code` equal to `transcript_read_server_busy`** also occurs on very large sessions, but here a retry is correct. It is not a sign that the organization went over a rate limit. Wait out the `retry-after` seconds and resend the request unchanged, including any `page` value.

**503 Service Unavailable** is what you get when the organization's customer-managed encryption key is unusable, for example after revocation. A per-message `provenance.reason` called `cmek_key_revoked` is reserved for that condition. It is not currently returned, because the 503 takes its place, yet the client should handle it for forward compatibility.